Two data engineers leave the office with Claude Desktop on 3P still running and open local sessions in the Code tab from a train. One session works at once. The other, which a corporate launcher started, keeps trying the office proxy.

The difference is a check that the app makes. Normally it keeps handing a previously resolved proxy to new sessions after the device changes networks. Before a local Code session starts, while the OS or PAC (proxy auto-configuration) answer is a direct connection, the app tests both paths. If the inference endpoint accepts a connection and the remembered proxy doesn't, the app skips that proxy.

Sessions started by a corporate launcher do not get this check, which explains the second engineer's trouble. She can quit and reopen Claude Desktop to clear the remembered proxy.